A `400` with no `error_code` on a channel removal request in the Claude Tag API (beta, Claude Enterprise only) means nothing was removed, for one of two reasons. The channel may be a Slack group direct message, in which case you skip it. Or it has certain settings that an organization owner manages in claude.ai, such as a restricted runner pool, in which case you ask an organization owner to remove the channel in claude.ai. Both cases hold for every organization, with Claude on or off.